**I like credentials spelled out in code. Which imports from the Anthropic Python SDK handle a token file mounted in an EKS pod?**

Import `IdentityTokenFile` and `WorkloadIdentityCredentials` from `anthropic`. The first points at the projected service-account token on disk. The second bundles that provider with the Workload Identity Federation (WIF) IDs and goes into the client's `credentials` argument:

```python
import os

import anthropic
from anthropic import IdentityTokenFile, WorkloadIdentityCredentials

client = anthropic.Anthropic(
    credentials=WorkloadIdentityCredentials(
        identity_token_provider=IdentityTokenFile(
            "/var/run/secrets/anthropic.com/token"
        ),
        federation_rule_id=os.environ["ANTHROPIC_FEDERATION_RULE_ID"],
        organization_id=os.environ["ANTHROPIC_ORGANIZATION_ID"],
        service_account_id=os.environ["ANTHROPIC_SERVICE_ACCOUNT_ID"],
        workspace_id=os.environ.get("ANTHROPIC_WORKSPACE_ID"),
    ),
)

message = client.messages.create(
    model="claude-opus-5-6",
    max_tokens=1024,
    messages=[{"role": "user", "content": "Hello from EKS"}],
)
```

Use whichever path your Pod spec mounts the token at. The SDK gets the identity token from that file and takes care of both the exchange and the refresh, so your application only makes its usual Claude API calls.